**Artifacts and in-line visualizations in Claude: a comparison**

Claude's conversations can contain two kinds of created material that are easy to confuse. Artifacts were already part of Claude's conversations when, on March 12, 2026, Anthropic announced a second kind in beta: interactive charts, diagrams and other visualizations that Claude creates in-line in its chat responses. Anthropic drew the distinction between them along three lines.

**Purpose.** An artifact is a tool or document created by Claude and designed to be shared or downloaded as more polished work. An in-line chart, diagram or visualization has a different job. Claude builds it to aid the user's understanding while it is discussing the topic at hand.

**Lifespan.** Anthropic calls artifacts permanent. In-line visualizations are temporary, and in Anthropic's words, "they change or disappear as the conversation evolves."

**Placement.** The new visualizations appear in-line, inside the flow of the conversation, rather than in a side panel.

These differences point to different uses. A person who wants a finished document or tool to hand to someone else is describing an artifact. A person who is partway through an explanation and wants a concept drawn out at that moment is describing an in-line visualization, and should not expect it to stay in its current form once the discussion moves on.